**The system prompt when an EFS end customer holds the storage**

The system prompt is omitted, along with tool definitions, from transcripts received by an end customer who holds their own S3 bucket and KMS key for Enterprise Frontier Safeguards (EFS) on Amazon Bedrock. That has a consequence for how a platform serving Claude builds its requests: it should not place content from that customer's users in the system prompt. The customer's reviewers, who review Safety Cases because the customer holds the bucket and key, would not see it there.